**Budgets on Managed Agents deployments**

Deployments in Claude Managed Agents (beta) accept the same `budget` object that sessions accept. A deployment applies that budget to each session it starts. The object has a `type` of `"limit"` and a `max_list_cost` whose `amount` is a string of US cents, so the Python value below gives every started session a $5 cap:

```python
{"type": "limit", "max_list_cost": {"amount": "500", "currency": "USD"}}
```